# Five mistaken beliefs about fallback credit

Fallback credit (beta header `fallback-credit-2026-07-01`) gives a refused request a token that reduces the cost of retrying on another model. Each belief below is wrong in a specific way.

**"The token makes the retry free."** It discounts one thing: the tokens that the refused request read from the prompt cache, which are billed at the read price on the retry. The refusal and the retry's remaining tokens cost what they normally do.

**"It works wherever I run Claude."** The beta is limited to the Messages API. Managed Agents have no fallback credit, and batch processing doesn't hand out tokens or redeem them.

**"I can add `fallbacks` to the retry as a safety net."** The two conflict. A retry that sends `fallback_credit_token` can't set `fallbacks`.

**"Server tools that I already paid for won't be charged again."** That holds when the retry continues the partial response. A retry that starts from scratch can run those tools a second time, with a second charge.

**"Every platform supports the same models."** Claude Platform on AWS is a counterexample. Its beta covers eight models:

- Claude Fable 5.2, Claude Fable 5.1, and Claude Fable 5
- Claude Opus 5.6, Claude Opus 5.5, and Claude Opus 5
- Claude Sonnet 5.6 and Claude Sonnet 5.5

Claude Mythos 5.2 and Claude Mythos 5.1 are missing from that list, although the Claude API supports fallback credit for both.